A code reviewer on a hotel-management platform flags one line in a Go pull request. The author added the ready-made tool for searching tools and left its braces empty, copying the style of the web search and bash entries above it.

The reviewer is right. In the Anthropic Go SDK, most Anthropic-defined tools accept an empty `{}` because their `Name` and `Type` are `constant.*` types whose zero value marshals correctly. The tool-search params are the exception: `Type` is a string enum that must be set. Each of the two variants, regex and BM25, has its own value:

```go
regexSearch := anthropic.ToolSearchToolRegex20251119Param{
    Type: anthropic.ToolSearchToolRegex20251119TypeToolSearchToolRegex20251119,
}
bm25Search := anthropic.ToolSearchToolBm25_20251119Param{
    Type: anthropic.ToolSearchToolBm25_20251119TypeToolSearchToolBm25_20251119,
}
```

Whichever variant the team chooses is then wrapped in `ToolUnionParam` with its matching `Of*` field and placed in the request's `Tools:` slice.